At a plastics molder, the quality manager, Ken, insists that every document sent to a customer uses the approved company form. This week the form cannot be found, yet an estimator still has to draft a quote for a run of molded clips.

The quote-build skill in the Claude for Manufacturing plugin treats a quote as a controlled document that uses the plant's own template, captured during `onboarding`, and never the house style. When that template is unavailable, the skill uses a neutral quote structure that still covers every required section, such as line items, prices, quantity breaks, lead time, validity period, terms and the assumptions and exclusions list. It also flags that the controlled template was unavailable, so Ken and the estimator know before anything is released.